**The monthly cap no longer fits**

Usage of the Slack assistant has grown at Yasmin's property management firm, and the monthly ceiling picked on launch day is now too low. As the administrator who watches the budget, she wonders whether changing it means repeating setup.

It doesn't. The spend limit for Claude Tag, which is Claude in Slack channels on Team and Enterprise plans, is changed after launch at `claude.ai/admin-settings/usage/claude-tag`. The limit caps how much of the organization's usage balance Claude Tag can use each month.

Channel work draws from that balance rather than from individual seats. One-to-one direct messages from members who have connected a Claude account run on the member's own claude.ai account and aren't capped by the limit. An organization whose setup included the **Buy usage credits** step had no limit picker at launch and sets its limit at this same address.